# Decision guide: four profile choices for third-party Claude Desktop deployments

These choices arose with Claude Desktop v4.16336.0 (2026-11-03) and apply to third-party (3P) deployments.

**Which account setup may people use?** Set `deploymentMode`, which a bootstrap server cannot supply.

| Goal | Value |
|---|---|
| Only your third-party setup | `3p` |
| Only signed in to Claude.ai | `1p` |
| Each person chooses | `any` |

With `3p`, the same profile must hold your provider or `bootstrapUrl`, or Claude.ai's sign-in opens. Also set `disableDeploymentModeChooser` to `true`: Setup stopped offering it, but it is the only one of the two keys that older versions read.

**Should Chat and Cowork stay off?** If `coworkTabEnabled`, `chatTabEnabled` and `chatAdvancedFileAnalysisEnabled` keep both off, set `desktopHome` to `off` before removing them, because removal otherwise turns both on. The three keys were deprecated in favor of `desktopHome`, with the app set to stop reading them at 12:00 PM PT on December 17, 2026.

**OpenSSH or the built-in SSH library on Windows?** Doing nothing accepts a breaking change: hosts new to the device are reached through Microsoft OpenSSH 9.4 or newer, and on PCs that keep no app data that means every host. Choose `sshTransport` set to `builtin`, everywhere you manage settings, only if you accept that Mac and Linux will use the library too.

**Does a profile contain only expired settings?** Settings past their deprecation date, such as `organizationPluginsUrl`, became ignored instead of raising an error. Such a profile no longer locks local settings or displaces the Admin Console's configuration. Review the Admin Console's retention periods, since they then delete idle sessions permanently.